The allow verdict should be the first thing an Inference hooks archiving server sends, ahead of any storage work. Such a server (Claude Enterprise organizations only) allows every request and keeps the frame, the payload carrying the transcript. Answering before persisting keeps its round trip out of the user's critical path. In this Python `http.server` handler, `save_frame` stands for your own storage code, and signature verification is omitted:

```python
def do_POST(self):
    body = self.rfile.read(int(self.headers.get("Content-Length", 0)))
    verdict = b'{"action": "allow"}'
    self.send_response(200)
    self.send_header("Content-Type", "application/json")
    self.send_header("Content-Length", str(len(verdict)))
    self.end_headers()
    self.wfile.write(verdict)
    save_frame(body)  # only after the verdict is written
```